`stream.attachVideo(userId, VideoQuality.Video_360P)` in the Zoom Video SDK for web is an awaited call that returns a video element for the given user. The app is responsible for adding that element to the page itself, and leaving this step out is one listed reason video does not appear. The Zoom plugin's troubleshooting guide shows both steps:

```javascript
const videoElement = await stream.attachVideo(userId, VideoQuality.Video_360P);
container.appendChild(videoElement);
```